When is it safe to trust the JSON or execute the tool calls that Claude Sonnet 5.6 returns under structured outputs or strict tool use? The presence of content isn't enough, since a response can occasionally fail to match the schema. Such a response should be thrown out and the request repeated a limited number of times. The field that separates the cases is the stop reason, checked first: JSON is usable at `end_turn` alone, tools run at `tool_use` alone, and `schema_enforcement_failed` marks the mismatch (Amazon Bedrock returns an error for it instead).